**Q: My understanding is that Brand Voice concentrates on sales calls that went well rather than treating all calls the same. Correct?**

Yes. For Gong sales calls, the discover-brand skill in Tribe AI's Brand Voice plugin for Claude Cowork advises focusing on successful calls, because they represent brand voice that works. Average performers still play a part: the skill suggests comparing the language of top performers with that of average performers. It also recommends looking for consistent opening lines and closing patterns. Finally, it says to note the language used to handle objections, which reveals how the brand positions itself under pressure.